**Missing part prefixes in the data-consolidate normalization ladder**

The `data-consolidate` skill of the Claude for Manufacturing plugin handles a missing part prefix, such as `4471B` against `PN-4471-B`, under rung 3 of its normalization ladder. The ladder is the ordered set of key clean-up rules: trim, case, punctuation, leading zeros, revision suffix. The prefix case belongs to rung 3 only where exactly one part on the `parts` tab matches once its prefix is dropped. When it applies, the ladder says which prefix it used.